**Q: I run a tutoring app on Claude Fable 5.2, and when a student flips on "exam mode" in the middle of a session the rules need to change. On older setups I'd just overwrite `system`. Still the way to go?**

Not on Claude Fable 5.2. Resuming a stored conversation after changing `system` can fail the prefix check, and a failed check returns a 400 error.

You have two ways to deliver the exam-mode rules. The first is to put them in the newest turn, alongside the student's latest message. The second is to append a system message to the conversation, which works only where mid-conversation system messages are available. If they aren't available to you, use the newest turn.